**New to the Anthropic Go SDK here. I'm filling in `anthropic.SessionToolRunnerOptions` for a Claude Managed Agents session. What goes in `Tools` and `MaxIdle`?**

That struct configures the session tool runner, which executes allowed custom tool calls for you. It is the last argument to `client.Beta.Sessions.Events.NewToolRunner`.

`Tools` has the type `[]anthropic.BetaTool`. Build each entry with `toolrunner.NewBetaToolFromJSONSchema`, and give it the same name that the tool has on the agent.

`MaxIdle` is set through a pointer, so wrap the duration in `anthropic.Ptr`. A zero duration means there is no idle timeout:

```go
opts := anthropic.SessionToolRunnerOptions{
    Tools:   []anthropic.BetaTool{runTests},
    MaxIdle: anthropic.Ptr(time.Duration(0)), // no idle timeout
}
```

In this snippet `runTests` is a tool you built earlier with that constructor. Use the latest SDK version, since an older runner can run a call that was denied.